**Q: How does the vector search in Claude's text-to-SQL cookbook example rank schema matches, and what are the defaults?**

The Python `VectorDB` class in the Claude Cookbook guide "Text to SQL with Claude" (September 23, 2024) has the method `search(query, k=5, similarity_threshold=0.3)`. It scores every stored embedding against the query's embedding with `np.dot`, sorts from highest to lowest, keeps scores at or above the threshold, and returns at most `k` results:

```python
similarities = np.dot(self.embeddings, self.query_cache[query])
top_indices = np.argsort(similarities)[::-1]
return [
    {"metadata": self.metadata[i], "similarity": similarities[i]}
    for i in top_indices
    if similarities[i] >= similarity_threshold
][:k]
```

Here `self.query_cache[query]` holds the query's VoyageAI embedding. Each result is a dict with `"metadata"` and `"similarity"`. Fewer than `k` results come back when too few items reach the threshold.